**Finishing a large Claude API job sooner**

*Question:* Big pile of documents to classify, one request each, sent in sequence. I only care when the whole job ends. Options?

**Answer:** Two changes apply to a job whose finish time matters. First, run independent tasks concurrently instead of one after another. Second, pack several items into a single request where the task allows it. With these in place, your rate limits are what bound the job's time, so look up the current ones when planning. Packing needs an extra check: putting several documents in one request changes what Claude reads, so measure quality per item on an eval. A packed version that finishes earlier is only useful if each document's classification still holds up.